Stops and signals are the two kinds of limit on a Claude task. A stop is enforced from outside the model, either by the application's code or by the Claude API, and the model cannot see it. A signal is a count that the model can see and pace itself to, and nothing enforces it. They differ on both points: a stop is enforced but invisible, while a signal is visible but unenforced.